**Q: Am I right that the Clinical Trial Forecast integrator hands back its open questions separately from the synthesis text?**

You are. The integrator prompt in Anthropic's Clinical Trial Forecast skill (GitHub repository anthropics/life-sciences) guides the agent that maintains one report section's synthesis, and it closes with this line:

```
Return `synthesis_markdown` and `open_questions` (list of strings).
```

The agent therefore returns two outputs. One is `synthesis_markdown`, and the other is `open_questions`, which is a list of strings. Open questions also appear inside the synthesis itself, because the prompt tells the agent to keep a final section titled "Open questions" and requires those questions to be specific.